**Comparison: the built-in presentation components of the shopping and merchant agents in anthropics/commerce-agents**

Anthropic's commerce-agents repository contains reference packages for two roles, a shopping agent and a merchant agent. Both send output to a frontend through presentation components. A component is a tool: the model's arguments choose the ids, order and notes, and the server fills in facts such as titles, prices and metric values from records that tools returned during the session.

| | Shopping agent | Merchant agent |
|---|---|---|
| Defined in | `shopping_agent/enrichment.py` | `merchant_agent/enrichment.py` |
| Package directory | `shopping-agent/core/shopping_agent/` | `merchant-agent/core/merchant_agent/` |
| Components | `present_products`, `present_comparison`, `present_plan`, `present_guide`, `present_order_status`, `checkout`, `present_suggestions`, `present_disclosure` | `present_metrics`, `present_digest`, `present_change_preview`, `present_suggestions` |
| Count | Eight, one of them conditional | Four |

The two lists share one name, `present_suggestions`, the tool that carries a turn's suggestion chips, up to four of them.

Two shopping components have conditions that their names do not show. The `checkout` component renders the cart and charges nothing, so a call to it is a display step and no payment results. The `present_disclosure` component is the conditional one: it is registered only with `enable_disclosures`, and its content is filled from `StorefrontBackend.get_disclosure`. A shopping agent running without `enable_disclosures` therefore has seven built-in components registered.

The merchant's four components are listed with no comparable registration condition.